**Why does my server both receive a request from Claude and send one to `auth.claude.com` during connector sign-up? Seems redundant.**

The two requests go to different places and ask different questions. Claude's request arrives at your authorization server and asks for access to the person's account with you. To answer it, you need to know who the person is, so inside that first request you send your own sign-in request to `auth.claude.com`, which asks for their identity. The person approves that second request on Claude's approval page. The outer request is about access to an account on your side, and the inner one is about identity. This flow is part of signing in with Claude, a Beta Service whose endpoints can change.